# The Layout of the Zoom Plugin's video-sdk/web Skill

The partner-built Zoom plugin for Claude, found in the anthropics/knowledge-work-plugins repository, includes a skill called `video-sdk/web`. It gives guidance on the Zoom Video SDK for Web, the JavaScript library for custom browser video sessions, and it arranges its documents in four folders.

The `concepts` folder explains core architecture in two files, the SDK architecture pattern and a 4-level singleton hierarchy guide. The `examples` folder is the largest, with ten files of working code: session join, video rendering, screen share, event handling, chat, command channel, recording, transcription, React hooks and framework integrations. Problem solving belongs to `troubleshooting`, whose single file covers common issues. Finally, `references` pairs the web API reference with an events reference.

The path that the skill recommends to newcomers passes through three of these folders. It begins in `concepts` with the architecture pattern. It then moves to `examples` for three steps in a fixed order: implementing session join with the JWT and join code, listening to events, and implementing video. It ends in `troubleshooting`, where a diagnostic checklist and error code tables help resolve any issues.

Two of the example files serve developers who work in a framework. `react-hooks.md` covers `@zoom/videosdk-react`, the official React library for the SDK. `framework-integrations.md` covers patterns for Next.js and Vue/Nuxt.